Having written several custom tools for a homebrewing recipe app, a developer now wants Claude to compute batch scaling by running a program. Out of habit she starts drafting a description and a JSON Schema with a `code` property, then wonders which fields to mark as required.

None of that is needed for the Claude API's code execution tool, the server-side tool that runs code in a sandboxed container on Anthropic's infrastructure. It requires no input schema. The declaration is a type and a name, placed in the `tools` array. In the Python SDK:

```python
response = client.messages.create(
    model="claude-opus-5-6",
    max_tokens=16000,
    messages=messages,
    tools=[{"type": "code_execution_20260120", "name": "code_execution"}],
)
```

Her own user-defined tools keep their name, description and `input_schema`. The code execution entry carries only `"type": "code_execution_20260120"` and `"name": "code_execution"`.